A scheduler glances at the floor map at midday, sees a press marked `OK` and is about to load a rush job on it. She should first ask how old that status is.

The map states this itself. In the Claude for Manufacturing plugin, the `daily-production-report` skill places its floor schematic below the report's freshness banner, and the schematic carries its own line: *"State as of the last export, [timestamp]. Not live."* What she sees is the press at the time of the last export, and the timestamp tells her when that was.

If an export is missing, the skill does not reuse old figures. The missing export becomes the first row of the banner, and the schematic's machines show *no data* rather than yesterday's numbers. This guards against a schematic that looks live and is a day old.